**`strictPluginOnlyCustomization` with `hooks` and skill pre-approval in Claude Code**

`strictPluginOnlyCustomization` is an entry in an organization's Claude Code managed settings. When it lists `hooks`, a personal or project skill whose frontmatter declares `hooks` loses its `allowed-tools` pre-approval, the grant that lets Claude use listed tools without prompting. Certain skills are exempt and keep the grant. To check whether this affects you, type `/status` in a session. If `Enterprise managed settings` appears, ask your administrator whether `hooks` is listed in `strictPluginOnlyCustomization`.